The Anthropic Computer Use Demo runs on Vertex from a locally built image tagged `computer-use-demo`. After the build, `gcloud auth application-default login` handles the Google Cloud login. The container then starts with `API_PROVIDER=vertex`, `CLOUD_ML_REGION` set to the Vertex region, and `ANTHROPIC_VERTEX_PROJECT_ID` set to the project ID. The credentials file under `$HOME/.config/gcloud` is mounted at the matching path under `/home/computeruse`.

```bash
docker build . -t computer-use-demo
gcloud auth application-default login
export VERTEX_REGION=%your_vertex_region%
export VERTEX_PROJECT_ID=%your_vertex_project_id%
docker run \
    -e API_PROVIDER=vertex \
    -e CLOUD_ML_REGION=$VERTEX_REGION \
    -e ANTHROPIC_VERTEX_PROJECT_ID=$VERTEX_PROJECT_ID \
    -v $HOME/.config/gcloud/application_default_credentials.json:/home/computeruse/.config/gcloud/application_default_credentials.json \
    -p 5900:5900 \
    -p 8501:8501 \
    -p 6080:6080 \
    -p 8080:8080 \
    -it computer-use-demo
```